# Pairing Conversation: The Shortest Route to Prompt Caching in Python

*Two developers are looking at a script that sends the same long manual to Claude with every question, using the Claude API Python SDK.*

**Ines:** We pay for this huge system prompt over and over. Does the Claude API have anything for that?

**Tobias:** Prompt caching. It exists to cut costs on requests with large context, and the savings reach up to 90%.

**Ines:** How much rewriting does it take?

**Tobias:** That depends on which of the two methods we pick. Automatic caching is a top-level `cache_control` parameter on the request, and it's the recommended one. Manual cache control puts `cache_control` on individual content blocks, for when you want fine-grained control.

**Ines:** Our `system` is a plain string. Do I have to restructure it?

**Tobias:** With the automatic method it can stay a string. You add one argument:

```python
import anthropic

client = anthropic.Anthropic()
response = client.messages.create(
    model="claude-opus-5-6",
    max_tokens=16000,
    cache_control={"type": "ephemeral"},
    system="You are an expert on this large document...",
    messages=[{"role": "user", "content": "Summarize the key points"}]
)
```

**Ines:** Nothing in there says what to cache.

**Tobias:** Correct, and nothing has to. You annotate no blocks. The API caches the last cacheable block in the request.

**Ines:** And if I later want to choose the block myself?

**Tobias:** Then we switch to the manual method and mark that block directly. One warning applies either way: caching matches on the request's prefix, so a single changed byte invalidates whatever follows it.